A team building an exam-prep site asks Claude to write a full study guide for each course. The longest guides hit the length limit halfway through a sentence, and the team's workaround is to throw the draft away and request a new one. What they want is the remainder of the guide that Claude already began.

Resumable Messages, a beta feature of the Claude API, addresses this problem. It lets a single assistant turn span several requests. When a long response stops early, the API can pause the turn and hand back a resumption token, a value that the application sends in a later request. Claude then continues from where it stopped and does not begin the guide again. To turn the feature on, the team sends the `resumption-2026-10-08` beta header along with `"resumption": {"type": "enabled"}` in the request.